Small business owners often find that the answer to one question is spread over several systems: the books, the payment processor, the CRM and email. Claude can pull those together and carry out a workflow of several steps from a brief request, provided the Claude for Small Business plugin is installed and set up. Each workflow is a skill, meaning instructions that guide Claude through the task. A weekly overview uses /monday-brief, month-end reconciliation uses /close-month, and payroll preparation uses /plan-payroll. Another skill in the plugin is /invoice-chase.